**Is constructing the MCP `Client` enough before listing tools?**

*I created a `Client` and went straight to `listTools()`, planning to pass the result to the Anthropic TypeScript SDK's beta MCP helpers. A colleague says I skipped something.*

Your colleague is right: the client has to be connected to a transport first. Both classes come from `@modelcontextprotocol/sdk`, the Model Context Protocol (MCP) package:

```typescript
import { Client } from "@modelcontextprotocol/sdk/client/index.js";
import { StdioClientTransport } from "@modelcontextprotocol/sdk/client/stdio.js";

const transport = new StdioClientTransport({ command: "mcp-server", args: [] });
const mcpClient = new Client({ name: "my-client", version: "1.0.0" });
await mcpClient.connect(transport);
```

The transport takes the server's command and arguments, and the client takes a name and a version. After `connect()` is awaited, fetch prompts, tools or resources with `getPrompt()`, `listTools()` or `readResource()`.